**Four questions for a rejected MCP request**

Is the token actually set, and set to the right value? Has it expired? Does it carry the permissions that the service requires? Is the header written in the correct format? A Claude Code plugin developer works through these four questions, according to the troubleshooting advice in the plugin-dev MCP authentication reference, when an MCP (Model Context Protocol) server answers with 401 Unauthorized.